**Model metadata is read-only, so I figured the Claude Opus 4.8 lookup URL could be called with no headers at all. Right?**

The raw HTTP request to the Claude Models API carries two headers. One is `x-api-key`, which holds your API key; reading it from the `$ANTHROPIC_API_KEY` environment variable keeps it out of the command text. The other is `anthropic-version`, set to `2026-10-21`. With curl:

```bash
curl https://api.anthropic.com/v1/models/claude-opus-4-8 \
  -H "x-api-key: $ANTHROPIC_API_KEY" \
  -H "anthropic-version: 2026-10-21"
```

The last path segment is the exact model ID. What comes back is JSON with `id`, `display_name`, `max_input_tokens`, `max_tokens` and `capabilities` for Claude Opus 4.8.